**Our nightly job archives every `idle` Claude Managed Agents session. Some use workflow runs. Is `idle` a good enough check?**

Not for those sessions. In Claude Managed Agents (beta), a session can sit at `idle` with a workflow run still open, and archiving it then has two possible outcomes. The request might fail with a 400 error, or it might go through and end the run.

Have the job deal with runs before archiving. Either send a `user.message` asking the agent to stop its runs, or hold off until each run has ended. Then confirm the session is `idle` and archive it, which in Python is `client.beta.sessions.archive(session.id)`. A `user.interrupt` event won't substitute for this step, since an interrupt doesn't end a run.